A popular Claude Code plugin can be missing from every marketplace (plugin catalog) that Anthropic publishes and still be available. The usual explanation is that its author lists it in a catalog of their own. These author-owned catalogs are called third-party marketplaces, and many widely used plugins live only in them. Since they get no review from Anthropic, check "Plugin security and trust" in the Claude Code docs before you add the author's marketplace.